CodeRabbit's eval harness for plan quality looked beyond the plans themselves. Because plans eventually produce code, the team could also measure whether the generated code worked, whether it contained extra scope, and how many tokens it took to get there. Running the same task with and without the planning step gave the team a way to isolate the value of planning itself. Anthropic reported these methods in its May 27, 2026 article on CodeRabbit's Claude-based orchestration system.